At a mid-sized software firm, five developers use an AI coding tool every day and the other eighty have barely opened it. The chief technology officer wonders whether this gap deserves her attention.

The foreword of Anthropic's guide on scaling agentic coding treats that gap as the critical question for technical leaders. It puts the question this way: "How do you scale agentic coding tools from a handful of early adopters to an entire engineering organization?" The reasoning rests on a shift that Anthropic describes. Over the year before the foreword was written, it says, agentic coding tools like Claude Code became "table stakes" for engineers, meaning a baseline expectation, and served as a "force multiplier" for organizations of all sizes. In the guide's terms, her five developers are the early adopters, and her task is reaching the other eighty.